`api_keys` in the Python SDK, `apiKeys` in the TypeScript SDK and `:api-keys` in the `ant` CLI all name the same Claude Admin API resource, `/v1/organizations/api_keys`. Its listed operations are `list` and `update`. No `create` method is shown for `client.beta.organization.api_keys`, and the CLI form is limited to `ant beta:organization:api-keys list|update`.

```python
for key in client.beta.organization.api_keys.list(limit=10):  # limit = page size
    print(key)
```